**Q: In the Claude Code Action repo, my understanding is that `bun run format` is the one that actually formats files and `bun run format:check` is the one that checks them. Have I got that straight?**

Yes. `bun run format` formats the code with Prettier, and `bun run format:check` checks the code's formatting. They are two of the four development scripts that the contributing guide for anthropics/claude-code-action lists:

- `bun test` runs all tests.
- `bun run typecheck` type checks the code.
- `bun run format` formats code with Prettier.
- `bun run format:check` checks code formatting.

Before pushing a branch for a pull request, the guide asks contributors to run three of them: `bun test`, `bun run typecheck` and `bun run format:check`.